A small accounting firm's developer finds the same connection code pasted into every tool of her invoicing integration. Changing how long a call waits would mean editing each copy.

The Python MCP Server Implementation Guide, in the mcp-builder skill of Anthropic's anthropics/skills repository, says to extract common functionality into reusable functions. Its example is one function for all API calls:

```python
async def _make_api_request(endpoint: str, method: str = "GET", **kwargs) -> dict:
    '''Reusable function for all API calls.'''
    async with httpx.AsyncClient() as client:
        response = await client.request(
            method,
            f"{API_BASE_URL}/{endpoint}",
            timeout=30.0,
            **kwargs
        )
        response.raise_for_status()
        return response.json()
```

It opens `httpx.AsyncClient()`, joins the endpoint to the `API_BASE_URL` constant, and sends the request with `timeout=30.0`. The method defaults to "GET", and extra keyword arguments pass through to `client.request`. It then calls `response.raise_for_status()` and returns the parsed JSON. Her tools can each call this function instead.